The Claude Fable 5.1 system prompt page is an entry in the Claude Platform release notes, located at https://platform.claude.com/docs/en/release-notes/system-prompts/claude-fable-5-1. On it, Anthropic publishes the system prompt that Claude Fable 5.1 (model ID `claude-fable-5-1`) uses on claude.ai and in the Claude apps. Those two surfaces are the scope of the page: the text shown there is the prompt for claude.ai and the Claude apps.